A hotel concierge bot needs a transcript view for front-desk staff, plus a log line showing which reply the next turn builds on. Its developer has been tracking both in separate variables. The SDK helper for message threads, a Claude API beta (header `message-threads-2026-08-12`) in which each later turn sends new messages and the `id` of the previous response, already exposes both values.

The full conversation is `thread.messages`, written `thread.Messages` in C#, `thread.Messages()` in Go, `thread.messages()` in Java and `$thread->messages()` in PHP.

The response `id` that the next turn continues from is `thread.previous_message_id`. TypeScript names it `thread.previousMessageId`, C# `thread.PreviousMessageID`, Go `thread.PreviousMessageID()`, Java `thread.previousMessageId()` and PHP `$thread->previousMessageId()`. The staff view can read the first, and the log can print the second.